**Troubleshooting: A Skill Works in Claude Code but Fails on the Claude API**

*Symptom.* A custom Agent Skill (a `SKILL.md` file of instructions, plus scripts) runs correctly in Claude Code. After it is uploaded to the Claude API and used in a Messages API request, its script cannot fetch remote data or cannot find a library.

*Background.* The environment that a Skill receives is set by the product surface, and moving from Claude Code to the Claude API changes both connectivity and dependency rules.

*Cause 1: the script makes a network call.* In Claude Code a Skill can reach whatever any other program on the user's computer can reach. On the Claude API it has no network access at all, which rules out external API calls and internet requests. Remove the call. If the data is static, bundle it with the Skill as a resource.

*Cause 2: the script installs or expects an extra package.* The Claude API provides pre-configured dependencies only, and new packages cannot be installed during execution. Look up the available packages in the code execution tool documentation and use one of those.

*Cause 3: the request is incomplete.* A Messages API request must name each Skill's `type` and `skill_id` in `container.skills` and must also include the code execution tool, since its container is where Skills run. Verify both parts.

*What to rule out.* Switching models is not the fix for these failures, since the limits come from the surface on which the Skill runs.